**Forum thread: "My C# model report for the Claude API won't build, and then it's incomplete"**

**Question.** I want a list of every model that the Anthropic C# SDK returns. My `Program.cs` uses top-level statements. It opens with a `record` for the report, collects lines in a `List<string>`, and loops with `await foreach (var m in client.Models.List())`. The build fails. When I tried `page.Items`, I only got one page's worth of models.

**Accepted answer.** There are four separate things to fix.

1. `client.Models.List()` gives you a `Task<ModelListPage>`. A task of a page cannot be enumerated asynchronously, so `await foreach` on it does not compile. Await the call into a page object before you loop.
2. `page.Items` holds the current page only. To cover all pages, run `await foreach` over `page.Paginate()`.
3. Your record at the top triggers CS8803, because top-level statements must precede type declarations. Move it below the final statement.
4. Look in your `.csproj` for `<ImplicitUsings>enable</ImplicitUsings>`. SDK samples assume that setting, and `dotnet new console` enables it. If your project lacks the line, add the imports your code needs from `System.Linq`, `System.Collections.Generic`, `System.Threading.Tasks` and `System.IO`. Your `List<string>` needs `System.Collections.Generic`.

This version applies all four fixes:

```csharp
using System;
using System.Collections.Generic;
using Anthropic;

AnthropicClient client = new();

var lines = new List<string>();
var page = await client.Models.List();
await foreach (var m in page.Paginate())
{
    lines.Add($"{m}");
}

Console.WriteLine(new Report(lines.Count));

record Report(int ModelCount);
```

**Follow-up from the asker.** The project was an older one with no `ImplicitUsings` line, so the explicit import was needed. It builds now.